An HVAC contractor needs something to happen whenever a work order opens, including at 3 a.m. when nobody is talking to Claude. Anthropic's build-connector skill, part of the small-business plugin, treats this as the one case for a Zap: a standing automation on Zapier's side that runs without Claude, acting around the clock whenever its event fires. The skill calls a Zap the exception, since its default is on-demand actions that run only when a skill runs.

Because a Zap keeps running and billing on its own, the skill attaches three conditions. The Zap is named explicitly in the consent step. It gets a name the contractor can identify in his dashboard six months later, such as "Claude: ServiceTrade open work orders," not "Zap 47". And it is turned on only after a test run passes.